**Q: I've been writing fiction for twenty years and judge drafts by gut feel. Does the Claude Academy creative course help turn that into something more concrete?**

It does, through what the course "AI Fluency for creative work" calls the inner loop, which pairs two AI Fluency competencies: Description and Discernment. You examine your own practice and put three things into words: what you do, how you do it, and how you work. That articulation then becomes the basis for explicit standards. For a novelist, the result is a stated set of criteria to evaluate a draft against.